A 429 response while reading or replacing a Claude organization's IP allowlist through the Admin API (beta) means the organization went past its allowed request rate. Writes are capped at 60 per minute and reads at 300 per minute. A job that resends an identical list uses up write capacity, since writes with no effect are still counted. Other Admin API endpoints have their own rate limits, apart from these. To learn how long to pause, read the `retry-after` header.